# Architecture decision record: adopting Claude Mythos 5.2 on Amazon Bedrock with a rollback path

**Status:** proposed, pending confirmation of access.

**Context.** Our service calls Claude Mythos 5.1 on Amazon Bedrock and rewrites its `system` prompt between requests. Claude Mythos 5.2 is the counterpart to Claude Fable 5.2 and is offered to organizations verified through Anthropic's verification programs, such as the Cyber Verification Program. Its prices are lower:

| USD per million tokens | Claude Mythos 5.1 | Claude Mythos 5.2 |
|---|---|---|
| Input | $10 | $8 |
| Output | $50 | $40 |
| Prompt cache reads | $0.25 | $0.20 |

Cache read prices differ by model, so our cost sheet stores one rate for each model.

**Decision.**

1. Confirm that our organization has access to Claude Mythos 5.2 before any model ID changes.
2. Run the prefix check test against `claude-mythos-5-2`. The prefix check fails when `system`, `tools` or earlier messages change mid-conversation and thinking blocks (the model's earlier reasoning) are then sent back. Claude Mythos 5.2 answers a failed check with a 400 error, which on Amazon Bedrock is a breaking change from Claude Mythos 5.1. Our `system` rewrite is this kind of edit.
3. Move open conversations forward. Claude Mythos 5.2 can read thinking blocks from `claude-mythos-5-1`, so their reasoning carries over.
4. Keep Claude Mythos 5.1 as the rollback target.

**Consequences.** Rollback is not symmetric with the upgrade. Claude Mythos 5.1 can't read blocks written by Claude Mythos 5.2, so the API removes them and the request succeeds. A rolled-back conversation loses that reasoning with no error to alert us, and its tokens are billed at the higher Claude Mythos 5.1 prices.